**A working prototype within a couple of weeks**

A couple of weeks was enough to get a working Claude prototype live at one frontline workforce management company, and production use followed shortly after. "Claude's performance reduced the need for complex prompt engineering or fallback systems," said the executive who gave this account in an Anthropic case study. He is Will Jensen, Senior Director of Strategic Projects at Fountain.